A resumption token, the value that Resumable Messages (beta) returns so that a stopped turn can continue, works only for the party that received it. Under the general rule, that party is an organization and a workspace. Claude Models on Google Cloud (Google managed) substitutes a single unit for both of them: the Google Cloud project. A token issued to one project is therefore usable by that project alone, and a resuming request from any other project can't use it.